After his client submits a teacher's answer to a paused quiz-generation job, Owen gets back only an acknowledgement and no quiz. He assumed the finished output would arrive in that reply.

In the persistent, Task-based workflow of Model Context Protocol (MCP) proposal SEP-2322 (created 2026-02-03), two stages remain after `tasks/input_response`. The client keeps polling `tasks/get` until the status is `completed`. It then calls `tasks/result` again with the same `taskId` to fetch the final content:

```json
{
  "id": 6,
  "jsonrpc": "2.0",
  "method": "tasks/result",
  "params": {
    "taskId": "echo_dc792e24-01b5-4c0a-abcb-0559848ca3c5"
  }
}
```

`tasks/result` therefore serves two purposes. It returns the input requests while the task is `input_required`, and it returns the final result once the task has completed. Owen notes that SEP-2322 is a Final proposal kept as a historical record, with later changes found in the current MCP specification.